**Who controls resources and prompts in MCP**

Model Context Protocol (MCP) servers expose capabilities to AI applications through tools, resources and prompts. This passage, written for protocol version 2026-07-28, compares the last two by asking who decides when each is used.

Resources are read-only data sources, such as file contents or calendars, and they are application-driven. The AI application chooses how to retrieve the available context, how to process it and how to present it. MCP mandates no particular user interface for discovering resources, so applications differ. One may show a tree or list view that resembles folders, and another may offer search and filters. Some include context automatically or make smart suggestions based on heuristics or AI selection, while others let the person select one resource or many, manually or in bulk. Resource pickers with previews and integration with existing file browsers and data explorers are also allowed.

Prompts follow a different rule. An MCP prompt is a reusable, structured template that defines expected inputs and interaction patterns. Server authors write prompts to supply parameterized instructions for a domain or to showcase how their server is best used. Control belongs to the user: a prompt requires explicit invocation and is not triggered automatically.

The two building blocks can work together, because prompts can be context-aware. A prompt may reference available resources and tools to create a comprehensive workflow. In a travel planner, the application might attach calendar data by its own heuristics, but a "Plan a vacation" prompt starts only when the user picks it.